**I wrote my own channel for Claude Code. How do I try it out locally?**

Start Claude Code with the `--dangerously-load-development-channels` flag. A channel is an MCP server that pushes events into a Claude Code session, and during the research preview custom channels aren't on the approved allowlist. The flag is how you load one for local testing.

For a server registered as `webhook` in your MCP config, the command is:

```bash
claude --dangerously-load-development-channels server:webhook
```

Claude Code shows a warning that lists the development channels being loaded, and you continue by selecting **I am using this for local development**. Team and Enterprise organizations must explicitly enable channels, so a "blocked by org policy" message means your organization admin needs to turn them on first.